After an acquisition, Hana manages two GitHub organizations and wants Claude Tag to work with both. She has authorized GitHub in her Claude organization's settings. The parent company's organization appears in the table but isn't hooked up, and the acquired company's organization doesn't appear at all.

Each case has its own step on **Organization settings > Git providers**. For the row that reads **Not linked**, she selects the **Link** button next to it. For the unlisted organization, she clicks **Add organization** beside the **GitHub** heading and completes the Claude GitHub App install on github.com. She is then returned to the page, with that organization's row showing **Connected**.

Hana must be an owner of each GitHub organization and an Owner in the Claude organization. An unlisted organization may also be hidden by GitHub single sign-on, which a note under the table reports.